The release job for a film studio's shot-list plugin keeps no state between runs. On days with nothing to promote, it fetches the plugin, copies whichever version is live, and sends that ID back as its choice. One day the ID belongs to a version the pipeline never built.

With the Plugins API, the `served_version_id` field shows what members are being served, and it might name a version saved in claude.ai. It is therefore the wrong place to learn what the pipeline wants served. The job should save the ID of each version it sets and use that saved ID whenever a run promotes no build:

```
POST /v1/organizations/plugins/{plugin_id}

{"served_version_id": "<the ID the pipeline stored>"}
```

This API takes an Enterprise Admin API key and is limited to Claude Enterprise organizations, without Claude Console organizations or those with HIPAA readiness enabled.